Tenants messaging a property-maintenance assistant should see an empty reply bubble open the moment the agent begins answering, before any words exist. The Python backend needs a cue for that moment and an ID to attach to the bubble.

Claude Managed Agents (beta, header `managed-agents-2026-04-01`) provides the cue as `event_start`, emitted on a stream that opted in to previews with `event_deltas=["agent.message"]`. No snapshot exists yet, so pass `None` to the SDK helper `accumulate_managed_agents_event` and store the result in `previews`, a dictionary keyed by event ID:

```python
match event.type:
    case "event_start":
        snapshot = accumulate_managed_agents_event(None, event)
        if snapshot is not None:
            previews[event.event.id] = snapshot
        print(event.event.type, event.event.id)
```

`event_start` has no `id` of its own. The upcoming event's ID is at `event.event.id`, and its type is at `event.event.type`. The later deltas and the buffered `agent.message`, which is the authoritative record, carry that same ID.